**Why one bank's CIO saw no real decision to make**

Software development was the area in which one South African bank's Group CIO judged Anthropic to be “way ahead.” Engineers at the bank picked Claude Code when left to select their own tools, and HR, marketing and the rest of head office moved to Claude Enterprise the same way. The assessment belongs to Andrew Baker of Capitec, whose full statement in Anthropic's customer story reads: “From a software development perspective, Anthropic was way ahead. The decision to use Claude wasn’t even a decision.”